Players of a tabletop role-playing companion load long campaign notes before asking Claude for a scene. The developer estimates size by dividing characters by a fixed number, and the estimate says nothing about caching or thinking.

The Claude API reports tokens in two places, and the app can use both. The first is the token counting API, whose usage and examples are at `https://platform.claude.com/docs/en/build-with-claude/token-counting.md`. It replaces the character arithmetic.

The second is the `usage` object in a Create a Message response, which includes cache token counts and thinking token counts. Its fields are in the reference at `https://platform.claude.com/docs/en/api/messages/create.md`.

So the developer calls the token counting API when she wants a count for the campaign notes, and she logs `usage` from every response to see the cache and thinking figures for each scene that was generated.